Practicing lawyers, in-house counsel and legal technologists are the three groups credited with writing the skills in one legal library that can be searched from inside Claude. A skill here means instructions for a single legal workflow, such as contract review. That statement of authorship comes from the Claude marketplace listing of the plugin that offers the library, which is named Lawve AI.